Someone researching Agent Skills has two places to look, depending on the question. Information about the Agent Skills standard itself is found at agentskills.io. Anthropic's own implementation of skills for Claude, meaning the actual folders of instructions, scripts and resources, is published on GitHub in the repository named anthropics/skills, whose README opens by drawing this distinction.